A construction-estimating firm runs two Python agents on `claude-sonnet-5-6`. One prices small repairs and sends its whole conversation back on every call. The other prices entire buildings, and its code swaps old messages for a recap. Both get a token allowance, and the developer wonders whether they need identical settings.

They differ in one field. Task budgets (beta, header `task-budgets-2026-03-13`) give Claude an advisory token allowance for an agentic loop, and the optional `remaining` field carries a remainder forward from earlier requests. The repair agent should omit it, since the server tracks the countdown from the full history. The building agent should send it, because the server has no memory of spend in messages the client removed.

```python
repair_config = {"task_budget": {"type": "tokens", "total": 64000}}

building_config = {
    "task_budget": {
        "type": "tokens",
        "total": 128000,
        "remaining": 128000 - tokens_spent_so_far,  # usage of removed messages
    },
}
```

Each dictionary is passed as `output_config`. Decrementing `remaining` while resending full history under-reports the budget and makes Claude finish early.